**Naming fixed costs in a Claude budget scenario prompt**

When Claude is asked in chat to draw budget scenarios side by side, the prompt can say which spending categories are fixed costs. A short remark such as "ops is mostly rent" does the job. With that information, Claude holds the named line steady across the scenarios. A user who knows which categories are fixed should include this alongside the total figure and the percentage split.